**Onboarding letter: four habits for our inventory agent's tool loop**

Welcome to the team. Our agent runs on the Claude Messages API with thinking turned on. Thinking is the reasoning Claude does before it answers, and it comes back in thinking blocks alongside the text. You will be touching the loop that calls tools, so please pick up these habits early.

Return the blocks with the results. When we send tool results to Claude, the thinking blocks from its response have to travel with them, because the API requires them at that step. Pass every block along exactly as it arrived. A block with no visible text is still sent, so don't write a filter that strips the empty ones.

Treat the past as fragile. It is tempting to reword the system prompt, swap a tool definition or tidy an earlier message halfway through a conversation. Any of those edits can invalidate the thinking blocks that follow it. The rules on preserved thinking say which edits are safe, so check them first.

Avoid the request options that clash with thinking. Forcing a tool call, or prefilling (writing the start of Claude's reply for it), either skips thinking or returns an error. Separately, if the thinking type differs between one request and the next, cached messages miss.

Keep the warehouse staff informed. They don't need Claude's reasoning, but they do want to know that a long task is moving. We display progress updates as a status line for this. These are brief notes that Claude writes between tool calls, saying what it has found and what it plans next, and showing them leaves the reasoning hidden.